The Microsoft Docs plugin for Claude is used through ordinary requests. A user asks Claude to look up any Microsoft technology topic and, according to the plugin's marketplace listing, Claude searches the official docs automatically. Users can also ask Claude to fetch full documentation pages. The listing suggests doing so when a complete tutorial or a detailed API reference is needed.